**Pausing, resuming, and running on demand**

*Going on leave for two weeks. Can I stop my Claude standup summary temporarily, then trigger one right when I'm back?*

Yes. The **Scheduled** page in Claude lets you pause a scheduled task, resume a paused one, and run a task on demand. Reach it through **Scheduled** in the left sidebar or under **Explore**, or at claude.ai/scheduled-task. Pause the standup summary before you leave, resume it on your return, and run it on demand to get a summary without waiting for the scheduled time. If the task uses a folder or has **Require this computer** on, it runs only while your computer is awake and Claude Desktop is open.